A retired accountant who uses Claude to draft letters likes to read agreements closely. In Anthropic's user agreement he met a capitalized word, "Providers," and he assumed it meant only vendors that perform services for Anthropic. He wrote that guess in the margin of his printout.

His guess covers only part of the meaning. In the update to the Consumer Terms of Service that took effect on April 15, 2024, Anthropic updated the definition of "Providers" to include four groups: its affiliates, its licensors, its distributors, and its service providers. Service providers are therefore one group among four that the update named. The accountant can correct his margin note by listing all four, and he can confirm them in the Claude Help Center article "Terms of Service Updates," which summarized the change and encouraged reading the updated terms in full.